Earlier in a chat, a contracts manager mentioned the name of his firm and the size of his team. Now he is setting up a plugin and wonders whether those remarks, or his older conversations, will turn up in the saved settings without his say.

The cold-start-interview skill of `legal-builder-hub`, in the anthropics/claude-for-legal repository, tells Claude to build a fresh practice profile from the user's answers only. Setup does not read personal Claude history, other conversations, or the CLAUDE.md file in the home directory. For something relevant that came up earlier in the same conversation, such as his firm or team, Claude is to ask before folding it in. The rule the skill states is direct: "Nothing gets added to configuration unless the user types or approves it."